**How to enable skill sharing with a group on Claude Enterprise**

Anthropic's Claude changelog entry of August 13, 2026 introduced, in beta, the ability for Claude Enterprise organizations to share a skill with an entire group. Sharing becomes possible only after an admin enables group sharing for skills and permits sharing with the chosen group. The steps below cover that setup.

1. **Open the group.** An admin goes to Organization settings > Groups and opens the group that should receive skills. By default, only admins can see groups, and this is where that default is changed.

2. **Set the group's three permissions.** For that group, the admin chooses who can discover it, who can share with it, and who can see its members.

3. **Turn on the setting for skills.** The admin then goes to Organization settings > Plugins & skills and turns on "Share with groups". This is required in addition to the choices made for the group itself.

4. **Check custom roles.** If the organization uses custom roles, a member's role also needs to allow sharing skills with groups. This step applies only to organizations that use custom roles.

The configuration is therefore spread across two settings pages. Organization settings > Groups controls an individual group's visibility and who may share with it, while Organization settings > Plugins & skills holds the switch that allows skills to be shared with groups.